**So I was reading about the Chief of Staff example in Anthropic's claude-cookbooks, and I assumed it can hand work off to other agents and has some finance data to look at. Is that correct?**

That is correct on both counts. The CLAUDE.md context file of this Claude Agent SDK example closes with a reminder addressed to the agent: "Remember: As Chief of Staff, you have access to financial data in the financial_data/ directory and can delegate specialized analysis to your subagents (financial-analyst and recruiter)." The financial data is therefore in `financial_data/`. The subagents, meaning helper agents that take on delegated analysis, are two: `financial-analyst` and `recruiter`.